**Where Claude Cowork gets the evidence for a customer postmortem**

Drafting a customer-facing postmortem takes a timeline, customer testimony and, if wanted, a list of recent changes. In Claude Cowork, each comes through a connector you add, with permissions and access under your control. Timestamps, decisions and status updates from the whole war-room channel come from Slack. Tickets opened during the impact window, in customers' own wording, come from Zendesk, which is set up as a custom connector. Deploys and merged changes from the 24 hours before the incident began come from GitHub, the one optional connector of the three.